# How to give `modernize-preflight` your code and your target stack

`modernize-preflight` is the command to run first in the code-modernization plugin (anthropics/claude-plugins-official). It checks the environment, notes the code's location and lists what needs fixing. It accepts `<system> [target-stack] [--source <path>]`.

**1. Decide how the code gets there.** The plugin looks in `legacy/$system`, with `$system` being the name you pass first. Place a copy there yourself or let that path be a symlink, which leaves a large repository in place. Nothing is copied for you, and Claude is instructed never to change anything under that path.

**2. Pass `--source <path>` to have the link made.** The path is a directory, absolute or relative. Claude is told to confirm that it exists and is neither the filesystem root nor your home directory. Only if `legacy/$system` does not exist yet does it create the link:

```
mkdir -p legacy && ln -s <absolute path> legacy/$system
```

Windows uses a junction:

```
cmd /c mklink /J legacy\$system <absolute path>
```

If `legacy/$system` is already there and points somewhere else, Claude is to say so and change nothing.

**3. Name a target stack if you have one.** It is the optional second argument, and anything there beginning with `--` counts as a flag instead. A version string is not accepted as proof that the target works. Claude is told to make a scratch directory outside `legacy/$system` with `mktemp -d`, create the smallest project the stack allows, restore and build it, run one passing test with the stack's real package manager and test framework, and delete it. A target that cannot build in your environment is reported as a finding.